# Worked example: a notes pane in a Claude Code mod

This JavaScript hook for a Claude Code mod (a plugin that draws its own interface) fills a pane with a text field and a list of deletable notes. It draws only in a pane opened with the id `notes`.

```javascript
let notes = []

on('ui.render', { component: 'Pane' }, async ($, e, next) => {
  if (e.requestId !== 'notes') return next(e)
  const { Box, Text, Button, Input } = $.ui.resolve(e)
  const redraw = () => $.ui.invalidate('ui.render')

  return Box({
    flexDirection: 'column',
    children: [
      Input({
        key: 'new-note',
        label: 'Note',
        placeholder: 'Type a note and press Enter',
        value: '',
        submitLabel: 'add',
        autoFocus: true,
        onSubmit: async (value) => {
          if (!value.trim()) return
          notes = [...notes, value.trim()]
          redraw()
          await $.store.set('notes', notes)
        },
      }),
      ...notes.map((note, i) =>
        Box({
          flexDirection: 'row',
          columnGap: 1,
          children: [
            Button({
              key: 'delete-' + i,
              label: 'x',
              plain: true,
              onPress: async () => {
                notes = notes.filter((_, j) => j !== i)
                redraw()
                await $.store.set('notes', notes)
              },
            }),
            Text({ children: [note] }),
          ],
        }),
      ),
    ],
  })
})
```

The first line passes every other pane along with `next(e)`, and `$.ui.resolve(e)` supplies the elements. The outer `Box` stacks the field over one row per note.

`autoFocus: true` makes the field the focused control when the pane opens. It takes no value other than `true`, so the delete buttons omit it, and the VS Code extension ignores it. Pressing Enter in the field calls `onSubmit(value)` with its text. An `Input` also offers `onInput(value)`, called on each change, which this pane doesn't need. Both the add and delete callbacks follow one cycle: change `notes`, ask for a redraw, save.

Each delete button carries its own `key` so the rows can be told apart. The `x` is merely a label, and typing that letter presses nothing. To delete a note, the user tabs to its button and presses Enter. The `✕` on the pane's top border is unrelated: Claude Code draws it for closing the pane.